Once a Python program has asked Claude for JSON that follows a schema, it needs the parsed result. With structured outputs in the Anthropic Python SDK, the request goes through `client.messages.parse()` with `output_format` set to a Pydantic model, and the returned response exposes the parsed data in its `parsed_output` attribute.

```python
from pydantic import BaseModel


class Metadata(BaseModel):
    request_id: str


client = Anthropic()
response = client.messages.parse(
    model="claude-opus-5-6",
    max_tokens=1024,
    output_format=Metadata,
    messages=[{"role": "user", "content": "Write metadata for request req_2abc3def."}],
)
result = response.parsed_output
```